**A minimal Python example for linked tools**

Kofi is prototyping a room booking assistant in Python and wants the smallest working code in which one MCP (Model Context Protocol) tool starts an event and another books rooms for it. The link between them is a handle, an ID that the server gives Claude and Claude sends back.

```python
import uuid

events = {}

@mcp.tool()
def create_event(name: str) -> dict:
    """Start planning an event. Returns an event_id."""
    event_id = str(uuid.uuid4())  # make the handle
    events[event_id] = {"name": name, "rooms": []}
    return {"event_id": event_id}  # give the handle to Claude

@mcp.tool()
def add_room(event_id: str, room_id: int) -> str:
    """Book a room for an event. Needs the event_id from create_event."""
    events[event_id]["rooms"].append(room_id)  # find the event by its handle
    return f"Booked room {room_id}."
```

`create_event` generates the `event_id`, saves the event under it and returns it. `add_room` takes the `event_id` as an input and finds the event. This version keeps records in the in-memory `events` dictionary, which is lost when the server restarts. Before hosting the MCP server, Kofi should replace the dictionary with a shared database.